**What is the Metricool Social Media Management plugin for Claude, and who makes it?**

Metricool Social Media Management is a plugin listed in the Claude marketplace and made by Metricool Software S.L. It is a set of guided skills for working with Metricool from inside Claude. The listing names three jobs the skills help with: scheduling a first post, reading how your social accounts did over the last 30 days, and finding the best times to post on each network. Someone who manages a brand's social accounts in Metricool could use it to check recent performance or pick posting times while talking to Claude.